`client.beta.messages.create` in the Python SDK accepts a `context_management` argument for threshold compaction, the beta Claude Messages API feature that summarizes older context at a token threshold. A `compact_20260112` edit with a `trigger` object sets the threshold, and `betas` carries `compact-2026-01-12`. This call to Claude Opus 5.6 compacts at 150,000 input tokens:

```python
client = anthropic.Anthropic()
messages = [{"role": "user", "content": "Help me build a website"}]
response = client.beta.messages.create(
    betas=["compact-2026-01-12"],
    model="claude-opus-5-6",
    max_tokens=16000,
    messages=messages,
    context_management={
        "edits": [
            {
                "type": "compact_20260112",
                "trigger": {"type": "input_tokens", "value": 150000},
            }
        ]
    },
)
```